**Q: Porting Java requests into a batch: what do I do about the server timeout?**

Our Claude requests use Resumable Messages and set `serverTimeoutMinutes`. I'm moving the workload to the Message Batches API. Can the setting come along, and if not, will requests always stop at the default?

**A:** Remove it. A batch request with Resumable Messages (beta, header `resumption-2026-10-08`) can't set `server_timeout_minutes`, which is `serverTimeoutMinutes` in Java and PHP and `ServerTimeoutMinutes` in C# and Go. Don't count on the default acting as a fixed stopping point, because a batch request that reaches the default server timeout might carry on running. Should it pause, nothing special applies: take the token from the result's stop details (`stopDetails` in Java) and send it back in a new batch, as for any other pause.